**`percentage_cached` in the multi-turn caching example**

`percentage_cached` is a Python variable in the Claude Cookbook prompt caching tutorial (August 14, 2024) giving the share of a Claude API input prompt served from the cache. It equals `cache_read_input_tokens / (input_tokens + cache_read_input_tokens) * 100`. Tokens written to the cache, `cache_creation_input_tokens`, are not part of the total. Below, `input_tokens_cache_read` holds `usage.cache_read_input_tokens`, or `"---"` as a fallback:

```python
total_input_tokens = input_tokens + (
    int(input_tokens_cache_read) if input_tokens_cache_read != "---" else 0
)
percentage_cached = (
    int(input_tokens_cache_read) / total_input_tokens * 100
    if input_tokens_cache_read != "---" and total_input_tokens > 0
    else 0
)
```